Kenji is a junior developer who asked Claude Code to write a date-parsing function. The result failed one unit test. He has since reworded his request four times, adding "please be careful" and "handle all edge cases," and the test is still red.

Rewording is the wrong move here. When Claude Code produces an incorrect result, the recommended recovery is to paste the failing test or the stack trace back to Claude and ask it to address that specific failure. A stack trace is the list of calls that a program prints when it hits an error.

Kenji stops editing his original request and sends this instead:

```
This test fails with the function you wrote:
<paste the failing test and its output here>
Address this specific failure.
```

Claude now has the actual failure to work from. Providing real error output is also one of the steps that typically resolves complaints about hallucinated answers.